A beta header is how a Claude Platform request opts in to an experimental feature or a new model capability that hasn't yet joined the standard API. Fallback credit is one feature that needs such a header. It is a Messages API beta that reduces the bill for retrying a refused request on another model. Send `fallback-credit-2026-07-01` on the first request, the one that may be refused, and send it again on the retry that carries the refusal's `fallback_credit_token`.